A kiosk that answers plant-care questions in garden centers is meant to run for years with little attention. Its developer picked one Claude model on Claude Platform on AWS, the Anthropic-operated Claude API reached through an AWS account, and wrote that choice into the kiosk's server code as though it were permanent.

That plan has a gap, because older Claude models do not stay available indefinitely. Anthropic regularly retires them as safer and more capable models launch, so a long-lived product should expect to change models at some point.

Anthropic publishes a list of all API deprecations on its model deprecations page, and the list gives recommended replacements. The developer can add a recurring check of that list to the kiosk's maintenance routine, move the model choice into a setting that is easy to edit, and switch to the recommended replacement when the current model is listed.